A draft slide on a company's financial position can be assembled from files a user already keeps in Box. The relevant figures come from the previous quarterly report and recent monthly updates, located by searching that user's folders, and the formatted draft is left for the team to add its insights. A follow-up asking for a spreadsheet version draws on the material found the first time. Anthropic's case study presents this sequence as the financial summary flow of the Box Agent.